For a comic-book shop's cataloguing tool, the plan on the whiteboard reads "one request per box of back issues." The developer expects that a single call can both describe the Claude assistant and start it working.

Managed Agents, a beta feature of Claude Platform, needs two calls in a fixed order. A session (one run) always references an agent (the saved configuration) that already exists as a `/v1/agents` object, so no session can come first.

```
POST /v1/agents     once: model, system, tools, mcp_servers, skills
POST /v1/sessions   every run: agent: "agent_abc123"
```

The developer makes the first call during setup and stores `agent.id` and `agent.version`. From then on the whiteboard plan holds: each box of comics is one `POST /v1/sessions` that points at the stored agent. The agent is a separate object because it is versioned, and sessions pin a version when they are created.